**Q: Getting a 403 from the admin tunnel lookup. Where do I find the specific error code?**

Read `error.details.error_code` in the response body. The Get Tunnel endpoint of Anthropic's Admin API, `GET /v1/organizations/tunnels/{tunnel_id}`, can return the code `sandbox_egress_restricted` in that field, and it comes with HTTP status 403.

Your error handling should not assume this is the only possible failure. Like any method, Get Tunnel can also return the Claude API's general HTTP errors, so check the field in the body before deciding what a failed MCP tunnel lookup was.

The beta endpoint itself is deprecated and due for removal after a migration window. New integrations should use `/v1/tunnels` on the Claude API.